**How many kinds of event can I pick out of `RawMessageStreamEvent`?**

*So far I've only used `TryPickContentBlockDelta` with the Claude API C# SDK. Before adding logging for the rest of the stream, I'd like the complete set. What else exists?*

`RawMessageStreamEvent`, the item type of a stream in the C# SDK, has six TryPick methods. Three have short names:

- `TryPickStart`
- `TryPickDelta`
- `TryPickStop`

The other three have `ContentBlock` in their names:

- `TryPickContentBlockStart`
- `TryPickContentBlockDelta`
- `TryPickContentBlockStop`

The naming drops the `Message`/`Raw` prefix, which explains the short names in the first group and means that `TryPickMessageStop` does not exist. If your logging needs the stop reason or usage, take them from the final `Message` that the SDK builds.